On the dashboard of a grant-writing tool, a badge was stuck on "working" long after Claude had finished the bulk run of draft proposals. The Ruby code behind the badge read:

```ruby
done = client.messages.batches.retrieve(batch.id).processing_status == "ended"
```

The bug lies in the quotation marks. For a Message Batch (a set of Claude API requests submitted together), the Claude Ruby SDK returns statuses as Symbols, so a comparison with the string `"ended"` never matches. Comparing with `:ended` fixes it:

```ruby
done = client.messages.batches.retrieve(batch.id).processing_status == :ended
```

Result types follow the same rule. When the tool later reads the drafts with `results_streaming`, each `entry.result.type` has to be tested against `:succeeded`, `:errored`, `:canceled` or `:expired`, with a leading colon each time.